Noor started her translation-workflow plugin with the placeholder name `test`, then changed it to `test-plugin`, and now wants it listed in the Claude plugin directory.

Neither name passes cleanly. The developer portal blocks a `name` in `plugin.json` with **Name is taken** when the whole name is a reserved word such as `claude`, `anthropic`, `official`, `plugin`, `mcp`, or `test`, when it is a marketplace name reserved for Anthropic, or when it presents the plugin as official. A name made only of generic words, such as `test-plugin`, can be submitted but is held with **Name may be confused with an existing listing**, and an Anthropic reviewer reads that version before it can go live.

The directory wants a name built around her own distinctive product or project name. Her project is called Lexibridge, so she chooses `lexibridge-translate`.